**Q: I'm new to this plugin and a bit puzzled. Why would an incident helper like claude-tag-oncall want access to our GitHub?**

A connected code host gives an investigation three things, and the claude-tag-oncall README names GitHub and GitLab as examples. First, it exposes recent merges and deploys, which answer the question "what changed just before onset", meaning just before the problem began. Second, it allows a fix to be linked to the actual change. Third, when the fix is code, it allows a draft PR (pull request) to be opened. The code host appears first in the README's rough priority order of tools to connect for the plugin, although no connection is required to begin using it.